Comments on a local-history forum appear under each poster's name. Since Claude account login was added, newcomers face an extra screen asking what they are called, and the moderator who maintains the code would like to prefill it.

Sign in with Claude shares information according to scopes, the space-separated permissions listed in the authorization URL at `https://auth.claude.com/oauth/authorize`. The forum currently requests `openid email`, which covers the user's identity and email address. The name comes with a third scope, `profile`. In the Python dictionary that becomes the query string, one entry changes:

```python
"scope": "openid email profile",
```

Everything else in the URL is built as before, including `response_type=code` and `code_challenge_method=S256`. For these scopes, the approval page doesn't ask the user for an organization. Sign in with Claude is in beta, so its parameters can change.